A weekly report on fuel, maintenance, dispatch, compliance or safety often raises questions about a particular figure. Claude can produce such reports from a fleet's live Samsara data and then take follow-up questions on any number in them. This pairing of weekly reports and follow-up questions is one of the capabilities listed for Samsara MCP, the Claude marketplace plugin that connects Claude to a user's Samsara account.